**AI Fluency for Scientists (beta): an overview**

Claude Academy offers a course called AI Fluency for Scientists, which is in beta. It is a structured program that teaches scientists how to approach their work in an AI-fluent way. The course has 40 lessons, takes about 3 hours, and gives no completion badge.

The intended learners are working scientists in the life sciences, whether their work is bench, computational or clinical. No AI experience is needed. A single lesson lasts 2 to 7 minutes, and most lessons are hands-on exercises done in Claude.

The lessons are grouped into six sections, in this order:

1. Lay the groundwork
2. Give AI the context and goals it needs
3. Build good habits for working with AI
4. Learn to work agentically
5. Find the edge of Claude's evolving capabilities
6. Set benchmarks for the progress that matters to you

The sequence starts with planning and context, moves through working habits, and ends with handing work over and measuring progress.

A learner builds three things along the way. The first is a workspace where Claude already knows the learner's research, so that it no longer has to be explained. The second is an agent that finds the new papers in the learner's field and reports every week. The third is a five-task benchmark, a set of tasks from the learner's own work that shows whether a new model is better at that work.